**Q: What is EvenUp, and who is it for?**

EvenUp is a legal startup in North America with an AI platform for personal injury (PI) law firms. Its customers range from solo practitioners to multi-state firms, and they use the platform across the case lifecycle rather than at a single stage. The company built the product around one idea: an injury victim's case shouldn't be weaker just because the firm representing them is smaller. EvenUp is the subject of an Anthropic customer case study, since Claude models power the reading and reasoning in its platform.